A program coordinator has a launch date for her nonprofit's new AI helpline and is tempted to push quality testing until after release. Anthropic asked Laura Liibbe, senior director of product at the National Domestic Workers Alliance (NDWA), what nonprofits deploying AI underestimate, and her answer bears on that choice. NDWA runs Ask Aya, an AI support tool for nannies, cleaners, and home care workers built on Claude, and Liibbe talks with many nonprofits deploying AI. She said: "Evaluating your AI platform's quality is so important. It can feel like an afterthought, and it needs to be central." Her reason was that there is so much work involved in making a platform verifiably trustworthy. By her account, the coordinator should treat evaluation as a core part of the project plan.